The **Access from** table on Claude Tag's GitHub page lists every repository picked for a place and every repository a bundle holds. Its **Set by** column reads **Here** for a repository picked for a place, or gives the name of the bundle that holds it. **Used at** names where each entry applies. The page, opened by selecting **GitHub** on the **Claude's connectors** tab under **Claude's access**, also shows how many GitHub accounts the Claude GitHub App is installed on.